The clinical-trial-protocol-skill is a skill in Anthropic's life-sciences GitHub repository, which serves as the Life Sciences Marketplace for Claude Code. In that marketplace, a skill is a domain-specific workflow that extends Claude's expertise. This one generates clinical trial protocols for medical devices or drugs. It begins from an intervention idea, meaning the device or drug to be studied, and it is built on what it calls a "modular, waypoint-based architecture": the work is split into independent steps, and analysis data is saved in files called waypoints.